**Q: Do subagents count against the token cap we set in Claude Desktop? I thought only the main conversation was counted.**

They count, as of Claude Desktop v19.9903.0 (2026-12-10). That release changed `inferenceMaxTokensPerWindow`, the managed configuration key for the maximum tokens per window, so that it counted all output of each model call made while Claude is working. Calls made by subagents were included in that total.

On v19.9903.0 and later, a job in which Claude hands work to several subagents adds the output of those subagent calls to the count, along with the output of Claude's own calls. If you chose your `inferenceMaxTokensPerWindow` value on the assumption that subagent output was excluded, check the number against this way of counting.